**I run marketing for a small team and I've never written a line of SQL. Our numbers live in MotherDuck. Am I right that I'd have to learn SQL before the Claude integration is any use to me?**

No. According to its Claude marketplace listing, the MotherDuck integration requires no SQL skills. You work in natural language, and the listing names three things you can do that way with the data in your MotherDuck data warehouse: explore it, visualize it and manage it. In practice, you put your question to the AI assistant in ordinary words instead of writing the query yourself.